**400 from the server-side-fallback header**

*Terse one. Do any dates work in `server-side-fallback-*`, or only certain ones?*

Only two dates work, and which of them applies depends on the shape of the Claude API's beta `fallbacks` parameter.

| Form of `fallbacks` | Accepted `anthropic-beta` values |
| --- | --- |
| Array, such as `[{"model": "claude-opus-4-8"}]` | `server-side-fallback-2026-06-01` or `server-side-fallback-2026-07-01` |
| Scalar, `"default"` | `server-side-fallback-2026-07-01` only |

Any other `server-side-fallback-*` value returns a 400. The July value is the one that serves both forms, so a curl request that may use either shape can carry this line:

```bash
-H "anthropic-beta: server-side-fallback-2026-07-01"
```